**I've always read a 401 from Claude as "bad API key." Does that hold wherever the models are hosted?**

Not everywhere. A 401 `authentication_error` says something is wrong with your credential, and which credential is suspect depends on the platform. An API key can trigger it by being malformed, revoked or expired. On Claude Platform on AWS, the same error can also point to your AWS credentials or to the request's SigV4 signature. On Claude Models on Google Cloud (Anthropic managed), your Google Cloud credentials can be the cause.

Read the message too. A 401 that begins `CORS requests are not allowed for this Organization` has nothing to do with the credential: it means a setting blocks requests sent directly from a browser.